**Q: Bedrock shop here. Claude Managed Agents: available to us or not?**

Available, in beta. Amazon Bedrock is one of four platforms that offer Claude Managed Agents, Anthropic's feature for building autonomous agents:

| Platform | Status |
| --- | --- |
| Claude API | beta |
| Amazon Bedrock | beta |
| Claude Platform on AWS | beta |
| Claude Models on Google Cloud (Anthropic managed) | beta |

Amazon Bedrock and Claude Platform on AWS are two separate entries on that list, so check which one your team uses. Moving to the Claude API would not get you a non-beta release, because Managed Agents has beta status there as well.